# Worked Example: Answering a Zoom CRC Request

A developer follows the webhook server example in the Zoom plugin from Anthropic's knowledge-work-plugins repository. They run `npm install express body-parser crypto`, enable JSON parsing with `app.use(express.json())`, define a `POST /webhook` route and start the Express.js app on port 3000. Next they add the webhook URL in Zoom.

According to the example, adding or changing a webhook URL causes Zoom to send a CRC (Challenge-Response Check) validation request, and the server must reply within 3 seconds. The POST body names the event, carries a token and includes a timestamp:

```json
{
  "event": "endpoint.url_validation",
  "payload": {
    "plainToken": "qgg8vlvZRS6UYooatFL8Aw"
  },
  "event_ts": 1654503849680
}
```

The server's `handleCRC` function takes `plainToken` from the payload and computes an HMAC-SHA256 hex digest of it, with the webhook secret token (`WEBHOOK_SECRET_TOKEN`) as the key:

```javascript
function handleCRC(req, res) {
  const { plainToken } = req.body.payload;

  const encryptedToken = crypto
    .createHmac('sha256', WEBHOOK_SECRET_TOKEN)
    .update(plainToken)
    .digest('hex');

  res.status(200).json({
    plainToken,
    encryptedToken
  });

  console.log('CRC validation successful');
}
```

The reply has status 200 and must contain both values, the original token and its hash. The sample response in the example looks like this:

```json
{
  "plainToken": "qgg8vlvZRS6UYooatFL8Aw",
  "encryptedToken": "23a89b634c017e5364a1c8d9c8ea909b60dd5599e2bb04bb1558d9c3a121faa5"
}
```

The time limit is not special to CRC. For ordinary events too, the example's rule is that a Zoom webhook endpoint should always respond with HTTP 200 within 3 seconds.